**New to Claude Code here. Every time I hit Enter to start a second line, my half-written prompt gets sent. How do I write more than one line?**

Enter submits the message in the Claude Code CLI, so a line break needs a different input. There are two that work in every terminal with no setup:

- Press Ctrl+J.
- Type `\` and then press Enter.

Either one adds a line break and leaves the prompt unsent, so you can keep typing and press Enter when the whole message is ready. Shift+Enter also works for a newline in most terminals, but its support varies by terminal emulator, which makes Ctrl+J and the backslash method the dependable choices on an unfamiliar machine.